Photo handling in Claude Desktop on 3P, version 20.10192.0 or later, removes the location and camera details from a JPEG, PNG, WebP, HEIC, or AVIF photo before the app sends it to a managed MCP server. Details that Claude Desktop can't read stay in the photo. Google Drive is an exception: a photo that Claude uploads keeps its location and camera details if the user signed in to Google's own Drive server, and not to a gateway in front of it. People who can open that photo in Drive can then see where it was taken.